**Q: If OpenShell's policy advisor guide is missing from the sandbox, surely an agent works out the `policy.local` API by itself and still asks for access?**

That is not what the openshell-policy project in anthropics/claude-quickstarts observed on NVIDIA OpenShell 0.1.2. The guide, expected at `/etc/openshell/skills/policy_advisor.md`, never reached the non-root workload under the docker driver. Agents that were told to read it found `policy.local` but would not guess its API, so they filed no policy proposals. The project's issue list gives the impact as agents being unable to file proposals without the guide.

As a workaround, the project's sandbox image copies OpenShell 0.1.2's guide in from `sandbox/openshell-skills/`.